**What goes in the config file for `cma-server check-gateway`? I was going to hand it my self-hosted Claude Managed Agents server's settings file as is.**

Give it a separate file, for example `check-gateway.yaml`. The command tests an MCP gateway with valid and invalid agent identity tokens, and its file takes only part of the server's settings: the `mcp` section, the `agent_identity` section, and `limits.mcp_call_timeout` if the server sets that.

Then edit `key_file` in the copy. The server's value, such as `/run/cma-server/agent-identity/signing-key.pem`, has to become the key's path on the machine where you run the command, like `./agent-identity/signing-key.pem`. If you moved the key directory into `compose`, the path is `./compose/agent-identity/signing-key.pem`. Pass the file with `-config check-gateway.yaml`.